Transparency, empathy and accountability set the tone when a brand reports an incident or outage. Excitement, confidence and a forward-looking outlook fit a product launch instead. Authority, nuance and evidence suit thought leadership, and a customer success story calls for celebration, specifics and credit given to the customer. These four recommendations come from Anthropic's Marketing plugin, where the brand-review skill lists them in its tone-by-situation guide.